**Using `claude --debug` and `[names]` to list refused skill names**

`claude --debug` starts Claude Code from your shell with a debug log, and `[names]` is the text to search for in that log after a "skill or command name refused" notice.

```bash
claude --debug
```

Every name that the notice counts gets one line there. Some hidden characters are written out as codes in the line, so a zero-width space shows as `\u{200B}`. That lets you see the position of a character that is otherwise invisible in the folder, file or `name:` value.